Claude Cowork runs agentic tasks, in which Claude completes multi-step work from start to finish, and these consume more capacity than regular chat. Anthropic explains that Claude coordinates multiple sub-agents and tool calls to complete complex work. Sub-agents are specialized agents that handle specific tasks end-to-end. Anthropic also notes that Cowork consumes limits faster than Chat.